**What happens if I leave out `access_type` when creating a Claude user profile?**

My call to `POST /v1/user_profiles` doesn't set it. Will it fail, or do I get some default?

**Answer:** You get a default. `access_type` is optional, like every other field of `POST /v1/user_profiles` in the Claude API. When it is absent, the request creates an `application` user profile, which is the type for end customers who use your product.

That holds even for the minimal body:

```json
{}
```

Sending this produces an `application` profile and returns it with its `uprof_` ID. A user profile is how Anthropic tells one end customer's requests apart from yours and from other customers', so send that ID on every request you make for the customer.